Over time, admins at a microservices-heavy payments company used claude.ai to give Claude in Slack write access to 1,200 repository entries. A new automation can read the list and send it back, but adding one repository fails.

This is a limit in the Claude Tag API, a beta for Claude Enterprise organizations only. A Bundle, the object through which that access is granted, can exceed 1,000 entries in a list when people fill it in claude.ai. The API lets you read an oversized list, send it back, and remove entries from it.

Adding is different. The request that adds an entry must also bring the list down to 1,000, or Update Bundle Repositories returns `400` with `repository_limit_exceeded`. Here, adding one entry means dropping at least 201 of the existing ones in that request.